Month-to-date spend on Claude Code Review is visible at claude.ai/analytics/code-review, provided the current month is the selected period. Pick any other period, such as last month, and no amount is displayed. The element that behaves this way is the card named "Code Review cost". For spend that matches the invoice, consult the Anthropic bill, since analytics figures can deviate from it.